**New to this. How do I tell the corporate-legal tabular review where my documents live and what file format I want back?**

Use options on the `/corporate-legal:tabular-review` command, part of the `corporate-legal` plugin in Anthropic's `anthropics/claude-for-legal` repository. The `--docs <path>` option names the document source, which can be a local folder, a Drive folder ID or a VDR (virtual data room) path. The `--output <xlsx|gsheets|csv>` option picks the output format. Leave out either one and the skill asks you for it. A third option, `--sample <n>`, sets how many documents are used to check the schema (the typed list of columns), and it defaults to 5. This run supplies a document folder along with an existing schema:

```
/corporate-legal:tabular-review --schema .review-schema.yaml --docs ./vdr/02-Contracts/
```